A marketing agency spreads its copywriting tool's traffic across two unlinked Claude API organizations, picking one at random for each request. Long conversations hop between them. That arrangement lost nothing on Claude Opus 5.5, whose thinking blocks aren't tied to an account.

Claude Opus 5.6 behaves differently. Its thinking blocks, which the application sends back with the history, work only in the account that produced them or in a linked one. Anywhere else, the API drops them. On the Claude API, an account in this sense is an organization. A conversation that jumps to the agency's other organization therefore continues without the blocks produced in the first, and this can happen with no error to signal it.

The tool should continue each conversation where it started. Recording the organization when a conversation begins, and sending every later turn through it, keeps Claude Opus 5.6's blocks usable.